**Q: I'm new to the computer use tool on the Claude API. Most clicks work, but dropdown menus and scrollbars keep going wrong. Did I break my mouse implementation?**

Not necessarily. The computer use tool lets Claude operate a desktop through screenshots plus mouse and keyboard actions that your application runs, and certain UI elements can be tricky to manipulate through mouse movements. Dropdowns and scrollbars are two such elements.

The suggested workaround is to prompt the model to use keyboard shortcuts for them. In the `computer_toolset_20260801` toolset, key presses go through the member tool named `key`, which accepts a single key or a `+`-joined combination such as `"Return"`, `"ctrl+s"` or `"alt+Tab"`. Tell Claude in your prompt to prefer the keyboard when it reaches the controls that have been failing.